After prototyping a tractor-repair assistant on the first-party Claude API with Claude Mythos 5.1 and US-only processing, a developer learns that production will run on Claude Platform on AWS. She needs to know which models keep the location control there.

That control is data residency, set with `inference_geo`. On Claude Platform on AWS it is available for both the Messages API and Claude Managed Agents on these models: Claude Fable 5.2, Fable 5.1, Fable 5, Opus 5.6, Opus 5.5, Opus 5, Opus 4.8, Opus 4.7, Opus 4.6, Sonnet 5.6, Sonnet 5.5, Sonnet 5, Sonnet 4.6 and Haiku 5.5.

No Claude Mythos model appears in that set, so her prototype's model has to be replaced with a listed Fable, Opus, Sonnet or Haiku version. Workspace geo, the setting for where data is stored at rest, is not configurable on this platform.